`with_options(default_headers=...)` takes part in a case-insensitive header merge in the `anthropic` Python SDK 1.x, along with `default_headers`, `extra_headers` and `ANTHROPIC_CUSTOM_HEADERS`. Names that differ only in upper or lower case identify one header, and whichever entry comes later replaces the earlier one. In this example only the value `"b"` is kept:

```python
client.with_options(default_headers={"X-Team": "a", "x-team": "b"})
```